**One MCP server unreachable after moving to a public address (Claude Enterprise MCP tunnel)**

*We moved an MCP server to a host with a public address, and now the proxy logs `IP validation failed`. Bad certificate?*

That message is about the address. The proxy in a Claude Enterprise MCP tunnel stack, which is the component that connects to your MCP servers, only connects to addresses inside an allowed range. For any other address it logs `IP validation failed`. By default the allowed ranges are the RFC 1918 private ranges and nothing else, so a public address is rejected. You can either put the MCP server back on an address inside those private ranges or allow another address range that covers its new address.